In a pull request for a ski-rental reservation site, a teammate proposes an optimization: read the server's credential file once into a global variable instead of opening it at every login. The site lets customers log in with Claude accounts.

The reviewer should decline. With Sign in with Claude, a beta feature of Claude Platform, this server authenticates to `auth.claude.com` using a client assertion, a short-lived JSON Web Token (JWT) from its identity provider. The file holding that JWT rotates, so a cached copy goes stale. The Python pattern reads it fresh on every call, from the path in the `CLIENT_ASSERTION_FILE` environment variable:

```python
import os
from pathlib import Path


def client_assertion() -> str:
    return Path(os.environ["CLIENT_ASSERTION_FILE"]).read_text().strip()
```

The JWT's `aud` claim must be the **Expected audience** on the app's **Client authentication** tab. A public client has no assertion and leaves this function out.